**Client-side fallback middleware: failed fallback requests while streaming**

The client-side refusal fallback middleware (beta) in the Claude SDKs tries the entries of your fallback list in order after a refusal. During streaming, it skips a fallback request that fails and moves the refusal's credit token on to the next entry. When all entries fail, your code gets the refusal. In TypeScript, the `onError` option is called when a streamed refusal reaches your code.